A bike courier in Chicago keeps his money spread over a checking account and two cards, and he is tired of adding it all up on his phone between deliveries. He pays for Claude's Pro plan and wonders whether he can have Claude look at those accounts for him.

The feature that does this is Personal Finance in Claude, which connects bank and card accounts with read-only access. Anthropic announced it on November 5, 2026, and said it would start rolling out in beta that week on the Pro, Max, and Ultra plans in the US. His plan and his country both match those terms. Because the announcement described the start of a rollout, he can begin once he sees Personal Finance in Claude's sidebar.